A workload authorization grant, or WAG, gives an agent in Claude Managed Agents a way to call an OAuth-protected MCP server under the agent's own identity. It is meant for agents that don't act for any one user, such as an agent that triages all new support tickets. It is the wrong tool when an agent acts for a specific person, for example by reading that person's email. In that case, store the user's token in a vault. WAG is in beta on the Claude API, and organizations get it by request.